A "not found" response keeps coming back to Thi Ha Novak's script when it asks for a project label category by ID. She has checked the `tkey_` ID twice and is sure it is right.

With the Claude API's Get Project Tag Key endpoint (`GET /v1/organizations/apps/project_tag_keys/{project_tag_key_id}`), a `404` has two causes worth checking beyond the ID. The first is a missing `anthropic-beta: ce-project-tags-2026-10-09` header. The SDKs and the `ant` CLI send it automatically, but a raw HTTP request has to include it. The second is the organization itself: one that doesn't have access to project tags also gets `404`.

Thi Ha should confirm the header first, then confirm her organization has access. The Admin API for project tags is in beta for eligible Claude Enterprise organizations.